Budget planning for the next half-year is under way, and a procurement lead at a logistics firm wants to see contract deadlines six months out. He also suspects that one cancellation date slipped by last month.

Both questions go to the renewal-tracker skill in the commercial-legal plugin, from Anthropic's claude-for-legal GitHub repository. Run with no arguments, it shows what is coming up in the next 90 days:

```
/commercial-legal:renewal-tracker
```

The `--days N` argument changes that window, so his planning view is:

```
/commercial-legal:renewal-tracker --days 180
```

For the deadline he fears was lost, `--missed` runs what the skill calls Mode 4. That mode lists cancel-by deadlines, the last dates for giving notice, that passed without a recorded cancellation:

```
/commercial-legal:renewal-tracker --missed
```